**Q: Claude refused a request with a big cached prompt, and I want to retry on another model myself. Do I pay to write that cache all over again?**

Check the refusal's `stop_details` for a `fallback_credit_token`. If it's there, pass it in the `fallback_credit_token` body parameter of your retry to the beta Claude Messages API. The retry's cache-creation tokens for the prefix that was warm on the refused model are then billed at the cache-read rate.

```json
{"fallback_credit_token": "<token from stop_details>"}
```

The token must be redeemed by the same organization and workspace, with the same request body (optionally plus one appended `assistant` message continuing the partial response), on an eligible fallback model, on the same platform, and within 5 minutes of the refusal. A mismatch returns a 400.